After a GitHub pull request is opened, failing checks, merge conflicts, and review comments often follow. A developer who would rather start the next change can leave that follow-up to an agent that pushes commits for review feedback and tries to repair the checks and conflicts. Anthropic calls this agent PR Steward. It works on a team's open pull requests and is offered as a public beta to Claude organizations on a Team or Enterprise plan.